**Turning a callback code into tokens**

After a person approves, an app using Claude Platform OAuth (beta) receives a `code` on its callback and needs to trade it for tokens. It posts that code to `https://auth.claude.com/v1/oauth/token` with the `redirect_uri` it sent earlier and its PKCE `code_verifier`. It identifies itself with `client_id`, `client_assertion_type`, and `client_assertion`, a JWT from its identity provider. The `grant_type` for this exchange is `authorization_code`. These are the body parameters, which can be form-encoded or JSON:

```
grant_type=authorization_code
code=<code>
redirect_uri=<redirect URI>
code_verifier=<verifier>
client_id=<client ID>
client_assertion_type=urn:ietf:params:oauth:client-assertion-type:jwt-bearer
client_assertion=<JWT>
```